**Q: Pressing Stop in a Cowork thread ends its tracking of my PR for good, right?**

It doesn't. A pull request that a project thread already follows stays followed until you ask Claude to stop. Pressing **Stop** in the thread only holds news of it until you or the project's chat writes in that thread again. **Stop** in the project's chat has the same effect on each thread that began with a message of yours. Deleting a message in a thread is stricter: news then waits until you write a message there yourself. Pull request following exists when your organization deploys Claude Desktop with its own model provider, has turned on the project coordinator, and has set up the GitHub connector.